`name`, `name@marketplace`, and `name@skills-dir` are `claude plugin eval` targets for a Claude Code plugin you installed, as opposed to one you are developing. The first two identify an installed plugin by name, and the third does the same for a skills-directory plugin. Claude Code reads the plugin and the cases in its eval directory in place or from the installed copy. Results go under `./evals/results/` in your current directory, or under `./<dir>/results/` when you pass `--eval-dir`. Plugin evals need v2.1.269 or later.

```bash
claude plugin eval my-plugin@skills-dir
```